On public API design, the rules for hand-written code in REVIEW.md of Anthropic's anthropic-sdk-rust repository have reviewers report several things as "Important". They are a public struct or enum that cannot gain a field or a variant, an option passed by position, and a trait method or closure for callers to write that has no request or context type to grow in. Also reported is a type of another crate in the public API that `CLAUDE.md` does not name and that is not behind a Cargo feature.